# Look-alike capability names in the Claude Models API

Each model returned by the Claude Models API carries a `capabilities` object, and several of its entries come in pairs that sound alike but answer different questions.

**`server_tools.code_execution` and `code_execution`.** The nested entry says whether the model accepts the code execution tool. The top-level entry says whether code that Claude runs inside that tool can call the request's other tools, which is programmatic tool calling. For Claude Haiku 4.5 the two disagree:

```json
{
  "server_tools": {"code_execution": {"supported": true}},
  "code_execution": {"supported": false}
}
```

**`server_tools.supported` and the per-tool flags.** The summary flag is `true` when the model takes web search, code execution or both. To learn which, read `server_tools.web_search.supported` and `server_tools.code_execution.supported`. Each of those needs only one accepted version of the tool to be `true`, so other versions may be refused. Web fetch and other server tools fall outside `server_tools` altogether, and organization settings still apply: an administrator who disables web search makes requests that use it fail.

**`thinking.types.disabled` and `thinking.types.between_tools`.** The first covers `thinking: {type: "disabled"}`, which turns thinking off. The second covers `thinking: {type: "between_tools"}`, which turns off up-front thinking. In both, `supported` is `false` when the model rejects the setting with a 400 error. Claude Sonnet 5.5 reports `false` for `disabled` and `true` for `between_tools`. A model that has no thinking support reports `true` for `disabled`. Either setting can still be rejected under a `true` flag, for example when the request uses an effort level that the model doesn't allow with that setting.